A knowledge graph extracted with Claude has three kinds of data to persist: the nodes, the typed edges between them, and the alternative names found for each node. In a relational database each kind gets one table. Alternative names go in `aliases(entity_id, alias)`, edges go in `relations(source_id, target_id, predicate)`, and nodes go in `entities(id, name, type, summary)`. This is the Postgres mapping given by the Claude Cookbook guide "Knowledge graph construction with Claude" as an alternative to Neo4j or Neptune.